An agent that only has to look up a list of branches has no use for the ability to stop a run. That is Amara's view as a platform engineer at a game studio, and she wants each job she hands an AI agent to come with a short, fitting set of abilities.

The CloudBees Unify MCP Server allows this. It is the Claude marketplace connector that gives AI agents direct access to CloudBees Unify, a DevSecOps platform, through named tools. Its tool access can be scoped per request, so that an agent receives only the tools relevant to its task.

Because the scope is set for each request, it can differ from one task to the next. For the branch lookup Amara could scope access to `branches_list` and leave out `automation_stop`, while a later request about feature flags could be scoped to `flag_configuration_get`.